**Recognizing the SDK language from a middleware fragment**

Every Anthropic SDK expresses the same idea. Middleware functions form a chain, and each one receives the outgoing Claude request together with a next handler. That handler is the following middleware, or, at the end of the chain, the step that sends the request with the HTTP client. Responses return through the chain in the opposite order. Only the spelling varies, and a short fragment is often enough to identify the language.

**Clues in the forwarding call**

- A second argument named `cancellationToken`, as in `next(request, cancellationToken)`, marks C#.
- `nextClient.execute(request, requestOptions)` is Java.
- A bare `next(request)` is TypeScript, and the shorter `next(req)` is Go.
- Dollar signs, as in `$next($request)`, indicate PHP.
- `call_next.call(request)` is Ruby.
- `next.run(request)` is Rust.

**Clues in the registration code**

- `Handlers = [first, second]` appears in C#.
- Two SDKs chain one method call per middleware: Java writes `.addInterceptor(first).addInterceptor(second)`, and Rust writes `.middleware(first).middleware(second)`.
- `option.WithMiddleware(first, second)` appears in Go.
- `'middleware' => [$first, $second]` appears in PHP.
- `middleware: [first, second]` is ambiguous, because TypeScript and Ruby share it. The forwarding call tells them apart.

In each registration fragment, the middleware is supplied when the client is created. The request visits `first`, then `second`, then the HTTP client, and the response visits `second` before `first`.